A freelance developer working for a car dealership must add a showroom video and a new background picture to Zoom Rooms. He scans every path that begins with `/rooms` and cannot find where image or video files go.

In the Zoom Rooms Content API, the file endpoints sit outside the `/rooms` prefix. The Rooms inventory in the Zoom plugin for Claude (`anthropics/knowledge-work-plugins`) lists them at the end of the Zoom Rooms Content tag:

```
POST /zrbackground/files       AddZoomRoomsBackgroundImageLibraryContent
PUT  /zrbackground/files       UpdateZoomRoomsBackgroundImageLibraryContent
POST /zrdigitalsignage/files   Adddigitalsignageimageorvideo
PUT  /zrdigitalsignage/files   Updateadigitalsignageimageorvideofile
```

The background picture goes to `POST /zrbackground/files`, which adds background image library content. The showroom video goes to `POST /zrdigitalsignage/files`, which adds a digital signage image or video. A later change to either uses `PUT` on the same path. He checks each operation's Zoom API Hub page for its exact scopes.